**Where Claude for Desktop records MCP connection failures**

If Claude for Desktop cannot connect to a Model Context Protocol (MCP) server, the general record of connections and failed connections is the first thing worth reading. The app keeps that record in a file called `mcp.log`. Open it from `~/.config/Claude/logs/` if you are on Linux, or from `~/Library/Logs/Claude` if you are on macOS. Output produced by a particular server goes to its own differently named file in the same folder.